C++/CLI is the approach that the Zoom plugin's guide "SDK Wrappers and GUI Integration" (Anthropic's knowledge-work-plugins repository) prefers over P/Invoke for wrapping the Zoom SDK for C#/.NET. The guide compares them on four points. Complex C++ objects have native support in C++/CLI and are difficult with P/Invoke. Callbacks and delegates are bridged automatically, where P/Invoke needs manual marshaling. Object lifetime is handled automatically, where P/Invoke needs manual GC pinning. `std::function` patterns work through `std::bind`, and P/Invoke does not support them.